# `parentSettingsBehavior` is read from one selected source

`parentSettingsBehavior` counts only when it appears in the managed settings source that Claude Code has selected. Because adding any policy key can turn a source into the selected one, a Claude apps gateway administrator deploys this snippet in the managed settings file and mirrors all of it to any client-side source that outranks the file:

```json
{
  "forceLoginMethod": "gateway",
  "forceLoginGatewayUrl": "https://claude-gateway.internal.example.com",
  "parentSettingsBehavior": "merge"
}
```

Copying `parentSettingsBehavior` alone is the thing to avoid.